Every few minutes, a physics homework helper sends Claude a small filler request. Its developer added this out of fear that the simulation files Claude generated while running code would vanish once the cached prompt expired.

The filler rests on a wrong assumption. On the Claude API, the code execution tool's container state is independent of the prompt cache. The container is where the code runs, while the prompt cache holds the request prefix (`tools`, `system`, then `messages`) for reuse. Keeping the cache warm is therefore not a way to preserve the container, and a cache miss says nothing about what the container holds.

One link to caching does exist, and it concerns results. Code execution is a server tool, so a request that already has a `cache_control` marker gets an automatic 5-minute breakpoint on the tool result, reported in `usage` under `cache_creation.ephemeral_5m_input_tokens`.